**A colleague told me to deploy the Claude for Government Office add-in from Settings > Add-ins, but my admin center has something called Integrated apps instead. Am I stuck?**

No, that page works as well. If your Microsoft 365 admin center shows **Integrated apps** instead of **Add-ins**, deploy Claude for Microsoft 365 (in early access in Claude for Government) this way:

1. Select **Settings > Integrated apps**.
2. Select **Upload custom apps**.
3. Choose **Office Add-in** as the app type.

Upload the `manifest-fedstart.xml` file that you saved from your Claude for Government host rather than entering its web address. That XML manifest tells Office where to load the add-in from. Your colleague's route is the one for GCC, GCC High, and DoD tenants, where Microsoft doesn't offer Integrated apps.